**Two refreshes timed out, and only one can be resent**

Say two customers' refreshes both run out of time. For the first, your back end was still waiting for `auth.claude.com` to answer a request it had delivered. The server may be working on it, so the token must never go out again, refreshes for that customer stop, and the customer is linked anew. This is a read timeout. For the second, no connection was ever made and the token stayed with you, which makes a later attempt harmless. This is a connect timeout. Both rules come from Linked billing in the Claude Platform OAuth beta.